**Q: I'm testing a flow with a dozen steps against my MCP server, and the MCP Inspector's `--cli` mode reconnects on every command. Is there anything that keeps the session alive? Could I also fire calls at it in parallel from several terminals?**

Use `mcpdo`, which holds a connection to the server open across many calls. It fits the cases where reconnecting for each `--cli` invocation is a nuisance: a multi-step flow over one session, a log you want to watch, or an agent using a server's tools mid-session.

Calls on one connection don't run in parallel, though. A connection handles a single call at a time, so commands sent to that same connection from other shells wait until it's their turn.